The contributing guidelines for the Bedrock edition of Anthropic's Prompt Engineering Interactive Tutorial cover licensing in two statements. They refer readers to the project's LICENSE file for the project's licensing. They also give contributors notice of a step to expect, in the maintainers' words: "We will ask you to confirm the licensing of your contribution."